**Finding out why a streamed response ended**

To learn the stop reason of a streamed Claude Messages API response, look toward the end of the stream. The opening `message_start` event cannot tell you, since its message has `stop_reason: null`, although it does supply `usage.input_tokens`. The real value appears in an event like this one, together with the cumulative output token count:

```sse
event: message_delta
data: {"type": "message_delta", "delta": {"stop_reason": "end_turn", "stop_sequence":null}, "usage": {"output_tokens": 15}}
```

So `stop_reason` is read from `delta`, and `output_tokens` from `usage`, in the `message_delta` event.